The **Key** on the **Details** tab of a Claude deployment is the API key that Claude Desktop on 3P (third-party) with Microsoft Foundry uses under the API-key approach. To reach it, go to **Build > Models** in the Microsoft Foundry portal with the **New Foundry** toggle on, and open the Claude deployment. Copy the key and place it in the managed configuration as `inferenceFoundryApiKey`. This step applies to the API-key approach only.